**Q: I've built multi-step workflows before and usually pass a short summary between steps. What does inbox-manager actually give the next skill in Anthropic's Small Business plugin?**

It passes the entire email thread. The inbox-manager skill tells Claude to hand over the whole thread rather than a summary, because the receiving skill needs the attachment, the sender's address, the full history, and the timestamps. The skill illustrates the risk with bills: a summary loses the invoice PDF, and that PDF is the only part `ap-processor`, the skill that extracts and codes line items from vendor bills, actually needs.